Administrators who want Claude Desktop on third-party (3P) left out of Windows Error Reporting, which can dump the app's memory after a hang or crash, add one registry value. It has two limits: it misses helper programs with other file names, and an existing `LocalDumps` key keeps Windows saving crash dumps to its specified folder. A device management tool can write the value to the 64-bit registry view. Otherwise, run this in elevated PowerShell and expect `The operation completed successfully.` as output:

```powershell
reg add "HKLM\SOFTWARE\Microsoft\Windows\Windows Error Reporting\ExcludedApplications" /v claude.exe /t REG_DWORD /d 1 /f /reg:64
```